**Aiera plugin (Claude marketplace)**

Aiera is a plugin listed in the Claude marketplace on claude.com. Its listing describes it as "Access to Aiera's financial data APIs, including live events, filings, company publications, and much more." Three kinds of data are named outright in that description: live events, filings and company publications. The plugin exposes this access as a set of named tools, such as `find_events`, `find_filings` and `find_company_docs`.